# Worked example: reading a second page of plugin marketplaces

An administrator of a Claude Enterprise organization wants the ID of every plugin marketplace, the places where the organization's and its members' Plugins live. She uses List Plugin Marketplaces in the Claude API's Plugins API, which is limited to Claude Enterprise organizations and excludes Claude Platform (Claude Console) organizations and those with HIPAA readiness enabled. Her Admin API key has the `read:plugins` scope and belongs to her organization.

Her first request is the minimal one:

```bash
curl https://api.anthropic.com/v1/organizations/plugin_marketplaces \
    -H 'anthropic-version: 2026-10-21' \
    -H "Authorization: Bearer $ANTHROPIC_API_KEY"
```

It returns HTTP 200. The JSON body has `data`, the array of marketplace objects, and `next_page`, which is either a token or null. Trimmed to one object and three of its fields, it reads:

```json
{
  "data": [
    {
      "id": "marketplace_01HxQ3v9KpZ2mTn8RwLc4Ys7",
      "name": "engineering-tools",
      "type": "plugin_marketplace"
    }
  ],
  "next_page": "page_MjAyNi0wOS0xNlQxNDowNTowOVo"
}
```

She records each `id`, all of which start with the prefix `marketplace_`. Because `next_page` holds a token, she copies it into the `page` query parameter of the following request:

```bash
curl "https://api.anthropic.com/v1/organizations/plugin_marketplaces?page=page_MjAyNi0wOS0xNlQxNDowNTowOVo" \
    -H 'anthropic-version: 2026-10-21' \
    -H "Authorization: Bearer $ANTHROPIC_API_KEY"
```

The same step repeats with each new token, and it stops once `next_page` is null and there is nothing left to pass. A page holds 20 items by default; the `limit` parameter accepts values from 1 to 1000.